A unique agent identity, as defined in Anthropic's "Zero Trust for AI Agents" guide, is a cryptographically rooted identifier that belongs to one agent instance and persists across its actions. Every instance needs one. It lets investigators filter audit logs by agent, reconstruct action sequences and attribute outcomes to specific instances. The guide adds that each agent should have its own access credentials, since giving multiple agents the same credentials fails to compartmentalize the risk.